A product lead at a software company is about to add AI agents to her app and wants a real adoption figure from another company to set expectations with her team. Notion, the collaborative AI workspace, offers one. Three weeks after it launched External Agents, a feature that brings outside agents to work natively in Notion, customers had created about 18,000 Claude agents. Notion product manager Eric Liu told Anthropic that those agents had done about 140,000 steps by then. He said Notion was pleasantly surprised by how quickly usage ramped up, given that there had been very little marketing. When she cites the figures, she should tie them to their window: they describe the first three weeks after the External Agents launch, on a feature built with Claude Managed Agents.